**The "By invite link" tab in Claude organization settings**

"By invite link" is the tab where an admin of a Claude Team or non-SSO Enterprise organization finds and copies the organization's invite link.

1. Open Organization settings > Members and click "Add member."
2. Select "By invite link," and turn on the Invite link toggle if it is off.
3. Copy the link with the button to its right.
4. Share it with the teammates to be added, for example in a Slack channel, email thread or team wiki.